**Four date suffixes: reading the versions of Claude's web fetch tool**

Claude's web fetch tool retrieves the full content of webpages and PDF documents, and the date in its `type` string selects a version:

- `web_fetch_20250910` performs a basic fetch.
- `web_fetch_20260209` offers dynamic filtering only.
- `web_fetch_20260309` offers dynamic filtering and cache bypass.
- `web_fetch_20260318`, the latest, supports dynamic filtering and adds response inclusion, a control for agentic workflows.

Dynamic filtering means that Claude writes and runs code to trim fetched content before it enters the context window. It works with Claude 4.6 and later models and with Claude Mythos Preview.

The gap between the first version and the other three matters in two places.

The first is Microsoft Foundry. A deployment hosted on Azure stops at `web_fetch_20250910`, so dynamic filtering, response inclusion and cache bypass are all missing there. A Foundry deployment hosted on Anthropic has no such ceiling. It serves web fetch through the Messages API on all models and supports every version, `web_fetch_20260318` included.

The second is zero data retention (ZDR). The tool is ZDR eligible, with restrictions for Covered Models, but versions dated `web_fetch_20260209` or later are by default outside two specific arrangements: Legacy ZDR and EFS ZDR. Dynamic filtering is the reason. Being the newest release earns `web_fetch_20260318` no exemption, since it filters like the two versions before it. Adding `"allowed_callers": ["direct"]` to the tool definition turns the filtering off.

The two limits differ in kind. The Azure limit comes from where the Foundry deployment is hosted and decides which version can be requested at all. The ZDR exclusion describes the default configuration of the newer versions and comes from a feature that the developer can switch off.